When Qodo's AI-generated review comments are waiting on the pull request for the current branch, a Claude Code user with the Qodo plugin can pull them into the session and fix them there. Two modes are available: interactive mode takes the issues one at a time, and batch mode addresses all of them together. To do this, the user types the command for the plugin's `qodo-pr-resolver` skill:

```
/qodo-pr-resolver
```